Checking how a Rust function handles a particular Claude API reply calls for a client whose answer you choose in advance. Anthropic's beta Rust SDK supplies one once `cargo add --dev anthropic --features test-util` has been run. Queue the reply, then pass the mock's client to your function:

```rust
let api = anthropic::transport::mock::MockHttpClient::new();
api.push_message(Message::mock("Paris"));
// pass api.client() to the code under test
```

`Message::mock` builds the queued reply, and the mock type is `MockHttpClient`.